**Prompts in Claude Code**

A prompt in Claude Code is an ordinary natural-language request, written the same way you would talk to any AI assistant. The guidance for writing one is to be as descriptive as possible. A request for a dark mode feature, for instance, can say that the mode should cover the entire app, that a toggle switch belongs on the header, and that the contrast color should be chosen to work with the existing light theme.